The self-hosted form of Claude Managed Agents is access-gated. There are two routes in. To request access, contact your Anthropic account team. If you are a member of a Claude Console organization that already has access, sign in to the Claude Console at `https://platform.claude.com` and switch to that organization.